For an aquarium's animal-care agent, a developer wants an overview of saved notes exactly two levels down, tanks and then species. The request asking for two levels comes back with a `400` error.

The notes are in a memory store, the beta Claude Managed Agents feature that keeps path-addressed text documents across sessions. When listing its memories, `depth` sets how far the list goes below `path_prefix`, the directory being listed, and only two behaviors exist. Omitting `depth` or passing `0` lists the whole subtree. Passing `1` lists only the immediate children. Every other value, including `2`, returns `400`.

In the Python SDK, one level looks like this:

```python
page = client.beta.memory_stores.memories.list(
    store.id,
    path_prefix="/tanks/",
    depth=1,
)
```

To show two levels, list the whole subtree and trim it in application code, or repeat the `depth=1` call with each deeper directory as `path_prefix`.